**Listing todo items and editing imported memory files in Claude Code**

The August 27, 2025 release of Claude Code, version 1.0.94, let Vertex users reach global endpoints for supported models. It also covered two tasks through slash commands. To directly edit any imported memory file, a user ran `/memory`, which gained that ability in this version. To see the current todo items as a list, a user ran the newly added `/todos`.